**Q: My task tracker is connected to Claude. What do I actually do in a chat to get its app to come up?**

If it's an interactive connector, meaning one that can show an app from its service in the conversation, follow these steps:

1. Select **+** in the message box and find the connector under **Connectors** or **Plugins**. Turn its toggle on if it's off.
2. Ask for something it can show, such as "Show my open tasks".
3. If Claude asks you to approve the tool, choose **Allow once** to approve it, or **Always allow** so Claude doesn't ask about that tool next time.
4. Work in the app that appears.

The steps are the same in claude.ai, the Claude desktop app, and Claude for iOS and Android. On mobile, **+** opens a menu where you select **Connectors**.